A backend engineer named Tomás is adapting his team's review automation and wonders why links to code in review comments must look a particular way. He is reading the `/code-review` command of the code-review plugin in anthropics/claude-plugins-official.

That command tells Claude to follow one format precisely when it links to code in inline comments, the comments attached to individual issues on a pull request. The shape is:

```
https://github.com/<owner>/<repo>/blob/<full git sha>/<file path>#L[start]-L[end]
```

The command's own example fills it in like this:

```
https://github.com/anthropics/claude-code/blob/c21d3c10bc8e898b7ac1a2d745bdc9bc4e423afe/package.json#L10-L15
```

The git sha is the full commit identifier, and `L10-L15` is the line range. The command gives a single reason for the strictness: otherwise the Markdown preview won't render correctly. Since the command also requires every issue in an inline comment to be cited and linked, each of those code links has to take this form.